**Q: Claude Approvals GitHub App is installed and linked. Do I now switch our required check over to the new app?**

Leave the required check's source exactly as it is. The Claude GitHub App still reports the **Claude Approvals** check; the second app is what lets Claude approve pull requests that `claude[bot]` opened.

What you should do is rerun the check on an open pull request from `claude[bot]`. With write access, post a new comment that has this alone on the first line:

```
@claude approvals rerun
```

That evaluates the latest commit again. Classifiers can run again during the evaluation, and those runs are billed.